**Tracing added at startup, nothing recorded**

A wine-pairing kiosk warms up by calling Claude as soon as it boots, and its developer finds no Anthropic SDK spans in OpenTelemetry. Three checks apply. The tracer provider, which creates spans and passes them to your exporter, must be registered before the first call. The SDK must be installed as tracing requires, in Python with `pip install --upgrade anthropic` plus `opentelemetry-sdk` if the app lacks it. And `ANTHROPIC_OPEN_TELEMETRY` must not be `false`.

This Python order prints spans to the console:

```python
from anthropic import Anthropic
from opentelemetry import trace
from opentelemetry.sdk.trace import TracerProvider
from opentelemetry.sdk.trace.export import ConsoleSpanExporter, SimpleSpanProcessor

provider = TracerProvider()
provider.add_span_processor(SimpleSpanProcessor(ConsoleSpanExporter()))
trace.set_tracer_provider(provider)

client = Anthropic()
message = client.messages.create(
    model="claude-opus-5-6",
    max_tokens=1024,
    messages=[{"role": "user", "content": "Hello, Claude"}],
)
```

Java has one more cause. If the Java SDK's spans miss the registered provider, or trace context never reaches the API, another dependency is setting `opentelemetry-api` below 1.57.0. Upgrade it to 1.57.0 or later.